**An internal wiki server, from unreachable to connected**

A team runs an MCP server for its internal wiki and wants it served through the company's Claude Enterprise MCP tunnel. Two pieces have to exist. On the infrastructure side, the tunnel stack gets a route that maps a name to the server. In claude.ai, the server gets one custom connector of its own. If the wiki server is routed already, the team skips the first piece. Creating the connector falls to a person who holds the Owner or Primary Owner role.